Data center space, power, and cooling are what an enterprise provides when it wants Claude running in its own facility. Building the dedicated deployment in that facility, and operating it afterward, falls to AWS. Anthropic described this division of work on Dec 2, 2026, for enterprises in approved geographies, under the name Claude via AWS AI Factories.